Researchers who want Claude to support scientific work with dedicated tools can turn to a feature that Anthropic offers in beta under the name Claude Science. Its purpose is to extend Claude with research tooling, and it is reached at claude.ai/science. Availability is still rolling out across Pro, Max, Ultra, Team, and Enterprise plans; Team and Enterprise organizations get it only after an Owner or Primary Owner switches it on.